An engineer is porting a home-made agent loop for a toy retailer's holiday gift guide. The old loop re-prompted the model with "carry on until finished" after every turn, and she wonders where that line belongs now.

It can be deleted. In Claude Managed Agents (beta), an outcome (a goal and rubric sent as `user.define_outcome`) runs an iterate, grade and revise loop, and the agent already knows to keep working until a terminal result. "Keep going" prompts shouldn't be sent.

Steering is still allowed when there is something new to say. A mid-outcome `user.message` such as "lead with gifts under twenty dollars" nudges the direction, and it is entirely optional. Two states reject it with a 400: a session paused at its budget (`budget_reached`), and a session waiting on the client (`stop_reason: requires_action`). With async tools, the message is usually accepted in the second state.